**Q: A teammate put `*.amazonaws.com` on our Claude Tag AWS connection to save time. Our channel's environment already has a tight list of hosts, so is the wildcard harmless?**

The environment doesn't contain it. On a cloud connection in Claude Tag's federated agent access, the provider-wide wildcards `*.amazonaws.com` and `*.googleapis.com` allow every host under that domain, including hosts that the channel's environment doesn't allow. To fix this, look at the **Allowed hosts** column of the **Cloud roles** table and check each connection for a wildcard. Where you find one, open the **Edit connection** dialog and replace it with specific hosts, for example `s3.us-east-1.amazonaws.com`, or `example-reports.s3.us-west-2.amazonaws.com` if Claude only needs one S3 bucket.